Upgrading Claude Code to get a new feature can leave you without it for one session. The new version adds the feature, yet the first launch after the upgrade may not offer it. The cause is that some additions depend on flags that Claude Code retrieves from Anthropic, not only on the version installed. Claude Code calls these flag-gated features, and a first-session gap after an upgrade is expected behavior for them.